`mcp.example.com:443` shows the host-and-port form of an entry in `mcp.allowed_hostnames`, the allowlist of Model Context Protocol (MCP) hosts in self-hosted Claude Managed Agents. Use this form whenever the MCP server's host also runs other services:

```yaml
mcp:
  allowed_hostnames:
    - mcp.example.com:443
```

If the port is omitted, anyone who can save an agent can aim it at any port on that host.